**Our tutoring app sits idle while students work through a problem. Could that downtime go toward having the Claude API condense the earlier conversation?**

On-demand compaction fits that pattern. The Messages API added it on September 14, 2026, in beta on the Claude API with the `compact-2026-09-04` beta header. The timing is yours to choose, and the compaction request can run in the background.

1. Send the messages you want condensed, along with the top-level `compaction` parameter and the beta header.
2. Read the signed `compaction` block that the API returns. It summarizes the messages you sent.
3. On later requests, put that block first and leave out the messages it summarizes, because the block stands in for them.